**The legacy `openURL` command contract**

The `openURL` command contract is a legacy JSON command format that Zoom's Virtual Agent sample repositories for Android and iOS still document, even though they mark it as deprecated. Its shape is:

```json
{"cmd":"openURL","value":"..."}
```

Samples Validation, a reference in the virtual-agent skill of the Zoom plugin, lists this under its contradictions and caveats. The Zoom plugin is a partner-built Claude plugin in anthropics/knowledge-work-plugins that helps with planning, building and debugging Zoom integrations.